**How much improvement to expect, by type of job**

The benefit of a newer model can depend on how hard the work is. A product that mostly makes single-turn edits will get good results from Claude Opus 5 but should expect a smaller difference from prior models. Work that is complex and long-running matches the model's purpose more closely: Claude Opus 5 was built for complex agentic coding and enterprise work, and it is especially strong on long-horizon agentic tasks.